**Q: Zoom Meeting SDK bot, Linux, running in Docker. Joins fine, zero audio. Why?**

The Zoom plugin's `meeting-sdk/linux` skill traces missing audio in Docker to a missing PulseAudio config, and its fix is to create the file `~/.config/zoomus.conf`. Raw audio needs PulseAudio and this config file even when the bot runs headless, and the skill calls this the number one issue for raw audio in Docker. These commands create the file:

```bash
mkdir -p ~/.config
cat > ~/.config/zoomus.conf << EOF
[General]
system.audio.type=default
EOF
```

The skill's full setup also installs `pulseaudio` and `pulseaudio-utils` and starts PulseAudio with virtual devices.